The `failed` flag in Anthropic's manual loop for the beta browser toolset records whether a call in the current turn has returned an error. It starts as false each time the loop begins a turn's calls, so a failure never carries into the next turn. After each call that runs, the flag is set from the result's `is_error` field. Python writes `failed = bool(result.get("is_error"))`, and TypeScript writes `failed = result.is_error === true`. While it's true, the turn's remaining calls from Claude are answered without running.

```python
failed = False  # at the start of each turn's calls
result = browser.tool_result(call)
failed = bool(result.get("is_error"))
```